An on-call engineer finds that the company's nightly Zoom sync has stopped because Zoom refused its token request, and nobody was told. The Zoom plugin for Claude addresses this in the error handling part of its guide "Backend Automation with Server-to-Server OAuth". When the call to `getZoomToken()`, the function that fetches the access token, fails with the error `invalid_client`, the example treats the cause as invalid credentials. It writes a log entry and alerts the operations team:

```javascript
try {
  const token = await getZoomToken();
} catch (error) {
  if (error.response?.data?.error === 'invalid_client') {
    // Invalid credentials
    logger.error('Invalid Zoom credentials');
    alertOps('Zoom integration broken - check credentials');
  }
}
```

The alert tells the team to check the Zoom credentials. The guide links to `oauth/troubleshooting/common-errors.md` for token errors.